"Could our system prompt be tighter?" is a question that can be answered without spending API money. Reading the Claude API prompt and comparing it with known patterns of dated, repeated or contradictory instructions is enough for a short reply. That unbilled review is one part of the `/claude-api prompt-audit` subcommand. The subcommand's other parts, which are its billed checks, its full report and its diff, are left out of a quick answer of this kind.